**`CLAUDE_CODE_SKIP_FAST_MODE_NETWORK_ERRORS`**

`CLAUDE_CODE_SKIP_FAST_MODE_NETWORK_ERRORS` set to `1` makes Claude Code treat a failed fast mode availability check as available. It is meant for networks that block the check's direct request to `api.anthropic.com`. The variable does not override an organization's decision: Claude Code still honors a "disabled by your organization" response.

```bash
export CLAUDE_CODE_SKIP_FAST_MODE_NETWORK_ERRORS="1"
claude
```